**I figured that once 64 async responses are being handled, the Anthropic Java SDK just parks further work in a queue. Correct?**

No, the overflow runs on the submitter. Each client has a completion executor, which starts async requests, processes their responses and, when a call completes, runs the callbacks you chained with methods such as `thenApply`. By default it has up to 64 threads. Once all 64 are occupied, for instance by callbacks that block, new work runs on whichever thread submits it. That can block the thread that made the call, or one of the HTTP client's threads. For blocking callbacks, supply your own executor through the `completionExecutor` builder method, available in the latest version of the SDK.